**Our tenant is Microsoft 365 GCC, so I figured I should set `azureCloud` to `us-gov-high` for the local Microsoft 365 connector in Claude Desktop on 3P. Right?**

No. A Microsoft 365 GCC tenant should leave `azureCloud` at `global`, which is also the default when you omit the field.

`azureCloud` is an optional field in the connector's `managedMcpServers` entry, and it accepts `global`, `us-gov-high`, or `us-gov-dod`. It selects the Microsoft Entra and Microsoft Graph hosts, and the two government values exist for GCC High and DoD tenants. A GCC High entry looks like this:

```json
{
  "name": "Microsoft 365",
  "server": "microsoft365",
  "tenantId": "DIRECTORY_TENANT_ID",
  "clientId": "APPLICATION_CLIENT_ID",
  "azureCloud": "us-gov-high"
}
```

For your GCC tenant, use the same entry without the `azureCloud` line.